**Where do I get the prompt and tool definitions for desk_agent, and how does my loop know when the assistant is done?**

The desk_agent package behind the Claude Cookbooks latency cookbook provides two functions for setup:

```python
system_prompt(*, no_commentary=False)
tool_specs(*, big_pages=False)
```

The first returns the system prompt, and appends `NO_COMMENTARY` if you ask for it. The second returns eight tools, five lookups and three recorders, in a form you can pass straight in as `tools`. A recorder is the tool the assistant calls to finish a task. `RECORDERS` tells you which recorder goes with each task type, and `is_terminal(name)` is true when the named tool is a recorder.